# Where the first-party Claude API leads the other platforms

Claude is offered through the first-party Claude API, Claude Platform on AWS (operated by Anthropic), Amazon Bedrock, Google Cloud Vertex AI and Microsoft Foundry. Three features are at their most complete on the first-party API.

**Server-side `fallbacks`.** The first-party API is the only platform where this feature is confirmed, and it is a beta there. Bedrock, Vertex AI and Foundry lack it. Claude Platform on AWS goes unnamed in the feature's docs, so applications on that platform handle fallbacks with the SDK middleware. Which beta value to send follows from how `fallbacks` is written:

| Form | Accepted beta value |
|---|---|
| `"default"` | `server-side-fallback-2026-07-01` |
| array | `server-side-fallback-2026-07-01` or `server-side-fallback-2026-06-01` |

Because the July value covers both forms, a codebase that mixes them can standardize on it.

**Cache diagnostics.** This one is generally available on the first-party API. Including the `diagnostics` object is the whole opt-in, and no beta header is involved. Bedrock and Vertex AI do not offer it. Its status on Claude Platform on AWS and Foundry is unconfirmed, since its docs list neither, so run a test on those two before depending on it.

**Fast mode.** Terms vary by model version. Claude Opus 5.5 has fast mode at $8 / $40 without any beta flag. For Claude Opus 5, it is a research preview on the first-party API, priced at $10 / $50, and Messages API requests must carry beta `fast-mode-2026-02-01`. A higher version number does not imply support: treat Claude Opus 5.6 as having no fast mode unless the Fast Mode docs page lists it.